A value of `"not_available"` for geography in the Claude API's legacy cost report means that the model doesn't support specifying an inference geo. The other two values are `"global"` and `"us"`. Which geo appears follows an order: first the requests' own `inference_geo` parameter, if set, and then the workspace's `default_inference_geo`. In `GET /v1/organizations/cost_report` results, this information lives in the `inference_geo` field, which holds `null` whenever grouping by inference geo isn't applied.